More than 1,500 is the number of Latin American businesses that were automating WhatsApp and Instagram sales conversations with one Claude-powered platform. The figure comes from a Claude Platform customer case study, and the platform belongs to Vambe, a startup from Chile that builds conversational AI for mid-sized companies in the region.